# How to start using IDC Quanta in Claude

IDC Quanta is the AI-powered technology intelligence platform of IDC Research (IDC). These steps follow Anthropic's article of October 28, 2026 on bringing Quanta into Claude.

1. **Get access.** If you are an IDC Quanta customer and use Claude, add the IDC Quanta connector from within Claude. If not, contact IDC or book a demo.

2. **Work where you already use Claude.** Quanta works wherever you use Claude, including the Claude app on desktop and mobile, Cowork, and the Microsoft Office add-ins.

3. **Describe the problem.** State the market, strategy or purchase you are working on. The IDC Quanta MCP connector for Claude returns finished analysis built on IDC's forecasts and data. The traditional route to an answer such as a vendor shortlist or competitive brief was to read through long reports.

4. **Supply your own context.** The article illustrates this twice. A CIO evaluating procurement software asks which vendors best fit her existing architecture and business requirements, and Claude returns an Excel scorecard of the top three, based on IDC's procurement database and MarketScape research. A CFO uploads next year's IT budget and asks how it compares to IDC's forecast. Claude reports where the two differ and by how much, and the data stays private to the customer.

5. **Check the citation.** Each answer cites the IDC document or dataset it came from, the article says. It also states that Quanta gives Claude the data and definitions an IDC analyst works from, so a market share or growth rate matches what IDC would publish.